At most 64 entries fit in a domain filter for the web fetch tool of a Managed Agents agent on Amazon Bedrock, and zero entries is not accepted: the field has to be left out rather than set to an empty list. Only bare hostnames such as "ads.example.com" are valid, with no scheme, no port and no path. These limits apply to both `blocked_domains` and `allowed_domains` in the `web_fetch` config of `anthropic_beta_bedrock_agent`, a resource of the Anthropic Terraform provider.

```terraform
tools = [{
  agent_toolset_20260401 = {
    configs = [{ web_fetch = { blocked_domains = ["ads.example.com"] } }]
  }
}]
```